A spreadsheet-cleanup agent runs generated scripts in a container for each accounting firm, and each firm pays for its Claude usage. The first prototype mounts one shared secrets file, holding every firm's credentials, into all containers.

That file has to go. With Linked billing, a Beta Service feature of Claude Platform OAuth, each customer has an access token that can bill only them and a refresh token that renews it. A sandbox gets one thing: the access token of the customer it serves. It never receives the refresh token or another firm's token. The back end performs each refresh and sends the new access token to the sandbox.

Before building this, the developer reads section 4.1(b) of the [Linked Billing Beta Terms](https://www.anthropic.com/legal/linked-billing-terms) and takes any question about it to their Anthropic account team.